A newly elected school board member keeps hearing that the district "has plenty of data" yet cannot say much about individual children. She wants to know whether any company has built AI tools for teachers that work on this problem. Anthropic's customer case study on Panorama describes one. Panorama is a small education company in North America that gives K-12 educators AI tools powered by Claude. Those tools turn fragmented student data into insights educators can act on, while keeping to strict privacy standards for sensitive educational information. On the technical side, Panorama builds on the Claude Platform and reaches Claude through Amazon Bedrock, with Amazon Web Services (AWS) listed as its partner.